**Q: We're a government agency with a FISMA ATO. I was told that exempts us from the Red Team Access security requirements altogether. True?**

Only three of them are covered. For government entities with Red Team Access in Anthropic's Cyber Verification Program, a FISMA Authority to Operate (ATO) with an annual independent Inspector General assessment against NIST SP 800-53 satisfies the Managed Devices, Background Checks, and Incident Procedure requirements. An equivalent national scheme does the same.

All other requirements continue to apply. Your agency still needs phishing-resistant multi-factor authentication, short-lived credentials, network egress controls, and removal of departed or reassigned Approved Users within 3 business days, among the rest.